**I closed the Claude pane while it was applying suggestions in Word, and now Track Changes is on. Will reopening the pane switch it off?**

Only under certain conditions. Claude for Word marks the document with `claude.trackingSwitchedOn` when it turns Track Changes on to apply a batch of suggestions. If the pane closes first, or Word does not turn Track Changes off, that value stays until the pane next opens in the document with write access. The add-in then removes it. It also turns Track Changes off, but only if all three of these hold:

- The pane runs in the same browser profile.
- The document is at the same path or URL.
- The batch started less than 10 minutes earlier.